Hitting a usage limit in Claude or Claude Code is not something that a subscription's API credits will fix. A Claude Ultra subscriber with $200 USD of monthly credit in a linked Claude Console organization has the same limits in those products as before the claim. That holds across Max, Ultra, and Team plans, whose included Claude API credits leave those limits unchanged.